**Q: Deployed a model upgrade on our PHP backend last night and the Claude API now rejects our thinking requests with a 400. The prompts didn't change. Any likely culprit?**

Search the request-building code for `budgetTokens`. That is the PHP SDK's spelling of `budget_tokens`, the extended thinking budget setting, and Claude 4.7 and later models answer it with a 400 error. If the upgrade took you to one of those models, a leftover budget is enough to cause the failure.

The name varies by SDK language: `budgetTokens` in PHP and Java, `BudgetTokens` in C# and Go. Remove the setting, then move from extended thinking to adaptive thinking and set thinking depth with effort, which is the recommended configuration on Claude 4.6 and later models.